**Four mistaken beliefs about Claude migration guides, corrected**

A migration guide on Claude Platform explains how to move from a previous Claude version to a current model. Developers who have not yet opened one sometimes hold the following assumptions.

**"One general guide covers every upgrade."** The guides are divided by target model, meaning the model that the application will use afterward. Claude Haiku 5.5, Claude Sonnet 5.6 and Claude Opus 5.6 are each treated in a separate, model-specific guide, so a developer heading to Claude Sonnet 5.6 reads the Claude Sonnet 5.6 migration guide and not the Opus one.

**"Then there must be exactly one guide per model."** The count is four guides for five models. Besides the three single-model guides for Opus 5.6, Sonnet 5.6 and Haiku 5.5, there is one joint guide that handles Claude Fable 5.2 together with Claude Mythos 5.2.

**"These guides are the introduction for people who are new to Claude."** Their stated purpose is different. They are written for migrating to the latest Claude models from previous Claude versions, so their reader is a developer whose application already runs on an earlier version and who wants to bring it to a newer model.

**"Once the guide runs out of answers, I am on my own."** Anthropic invites developers to contact support when they encounter any issues during migration. A team moving a chat application to Claude Haiku 5.5 that meets a problem it cannot explain has that option, and the same holds for a move to any of the other four models.